**Handing binder leads to the lab: a memo based on binder-gauntlet**

This memo summarises what the binder-gauntlet skill, in Anthropic's anthropics/life-sciences repository, passes to experimental colleagues along with designed protein binders.

*A control for each lead.* Check A7 yields one named binding-dead mutant per lead. It is made by proposing 2–3-residue hotspot knockouts or charge reversals at the designed interface and re-predicting the complex, with confidence and pose expected to collapse. This is not a ΔΔG scan, which needs Rosetta or FoldX, and single-alanine changes rarely move co-folding scores.

*Format notes.* Item B8 identifies which terminus is solvent-exposed and ≥ 15–20 Å from the interface, for attaching a tag, Fc or albumin binder. It gives the implied expression host (Cys-free with no glycosylation points to E. coli), says whether Trp or Tyr is present for A280 measurement, and describes gene-synthesis complexity through GC%, repeats and homopolymers.

*A limit on pharmacokinetics (PK).* An unmodified protein < 30–50 kDa is renally filtered, with a half-life of order minutes to hours. Half-life comes from format, such as Fc, albumin binding or PEG/polypeptide fusion, and not from sequence. The skill says to report no "predicted PK" beyond that.

*A limit on immunogenicity.* Under B9, predicted epitope density is compared with reference proteins if an HLA-II epitope predictor is available; otherwise immunogenicity is listed under "not checked". "Humanness" is undefined for de novo sequences, aggregation and epitope content are the computable levers, and the real assessment happens in vitro.

*Experiments needed regardless.* B10 lists expression/solubility/SEC, affinity and kinetics, the specificity panel, Tm, protease/serum stability, the structure of the complex, in-vitro immunogenicity and any PK.